**What exact value goes in Allowed hosts so that a Claude Managed Agents environment stops blocking my tunneled MCP server?**

Enter the host from the **Resolves to** line in the Claude Console's **Create session** dialog box. If that line reads `https://wiki.abcd1234.tunnel.anthropic.com/mcp`, the host is `wiki.abcd1234.tunnel.anthropic.com`.

The change is needed only when a warning below the **Environment** field says that the environment blocks MCP servers. Click **Edit environment**, which opens the environment in a new browser tab. Under **Networking**, add the host to **Allowed hosts**. The recommended setup leaves the **Allow MCP servers** checkbox unchecked. Click **Save**, then go back to the tab with the dialog box. MCP tunnels, which route traffic to MCP servers in your private network, are in research preview.